"The link is dead," a tester at a board-game publisher reports after pasting `https://docs.abc123.tunnel.anthropic.com/mcp` into a browser tab. The address is supposed to lead to the company's private rules-lookup server.

A browser result says nothing about this address. It belongs to a Claude Enterprise MCP tunnel, which lets members use a private Model Context Protocol (MCP) server from claude.ai as a custom connector. Here `abc123.tunnel.anthropic.com` is the tunnel domain, `docs` is the route name, and `/mcp` is the server's path. Claude is the only sender that can make requests to a tunnel domain, which rules out browsers and `curl` as test tools.

The valid check runs from Claude. An Owner (a member with the Owner or Primary Owner role) adds that URL under **Organization settings > Connectors**, and the tester then asks Claude a rules question that uses the connector.